The commerce agents blueprint, Anthropic's working reference for building shopping and merchant agents with Claude, runs on four platforms: the Claude API, Amazon Bedrock, Google Cloud, and Microsoft Foundry. Anthropic named these four in the Sep 2, 2026 changelog entry that announced the blueprint. In the blueprint, a shopping agent acts for the customer and a merchant agent acts for the store.